A game developer named Tomasz noticed something odd. One file watcher that Claude launched vanished as soon as a delegated job wrapped up, while another was still running after Claude had given its final reply.

In Claude Code, the difference depends on who started the background command. A subagent is a helper that Claude spawns with its own context window to handle a task. If a foreground subagent launched the command, it ends together with that subagent's run, whether the run finished, failed, or was interrupted. If the main conversation or a background subagent launched it, the command outlives the final response. It goes on until it exits, someone stops it, or it hits its time limit, which exists only in unattended sessions. For a watcher that must survive the delegated job, Tomasz should have the main conversation start it.